**Q: I thought Claude Cowork tasks could only be started and watched from my desk. Am I stuck at my computer if I want to see how one is going?**

You are not. A Claude Cowork task can be started or checked on from your phone or from any browser. Cowork is the way to delegate multi-step work to Claude, and both actions are available away from your desk: you can start a new task, or you can look in on one that is already underway. If you step out while Claude is working through a research task, you can check on it from your phone. Note that the Claude Academy course on Cowork still uses the Claude desktop app for lessons that work on folders on your computer.